**Prompt caching through Microsoft.Extensions.AI**

C# applications that call Claude through Microsoft.Extensions.AI gained prompt caching on 2026-04-23, when version 12.17.0 of the Anthropic C# SDK introduced an extension named `WithCacheControl`. Automatic caching was already present by then, having shipped on 2026-02-19 in version 12.8.0 as top-level cache control. For diagnosing cache behavior, version 12.21.0 (2026-05-13) brought support for the cache diagnostics beta.